**I'm writing a runbook for our on-call folks. Under what circumstances will deletion protection in the Anthropic Terraform provider make a plan fail?**

List three cases for a resource whose `deletion_protection` argument is on:

1. `terraform destroy` would destroy the resource.
2. Its resource block was deleted, which would destroy it.
3. A configuration change would replace it, such as a new `display_name` on an `anthropic_skill`.

When a plan fails because it would destroy a protected resource, nothing is destroyed. Add a warning to the runbook about replacements that Terraform forces through `-replace`, `replace_triggered_by` or a tainted resource. Those can plan without errors and then fail during the apply, possibly after destroying resources that depend on the protected one.